**Q: Our service routes conversations to different Claude models. Can I hard-code one assumption about whether earlier thinking survives into later turns?**

Avoid that. On the Claude API, which earlier thinking blocks are kept depends on the Claude model. (Thinking blocks are the blocks in a response that hold thinking.) No single retention rule is true for every model, so one hard-coded assumption may be right for some of your routes and wrong for others. Check the behavior for each model your service can call, and check again when you add one. The thinking context and caching reference in the Claude Platform docs states which earlier thinking blocks each model keeps.